**Activity Feed shows a chat was created. Where's the text of it?**

The Compliance API's Activity Feed doesn't hold it. The feed logs resource events, meaning who did what and when, and leaves out prompt and response text.

Whether the text is available elsewhere depends on the workload. For Claude Enterprise content, the chat, message, and file endpoints return message bodies when called with a Compliance Access Key carrying `read:compliance_user_data`. For Claude Console workloads and Claude API workloads authenticated with an API key, the Compliance API exposes no message content. There is one exception for those workloads: flagged messages that the Safety Cases API returns.